One latest-generation Voyage AI by MongoDB text embedding model is missing from the Atlas Embedding and Reranking API. Its weights are open under the Apache 2.0 license, so a developer building with Claude fetches it from Hugging Face and operates it independently. It also departs from its siblings on output size, defaulting to 2048 dimensions where `voyage-4-large`, `voyage-4`, `voyage-4-lite`, and `voyage-code-4` default to 1024. The model is `voyage-4-nano`, found at `voyageai/voyage-4-nano`.